Priya runs developer tooling at a logistics company. She emails every engineer a setup script that runs a check around tool calls and shows a custom line in the terminal, and half the team never installs it.

The Enterprise Admin Console can deliver both centrally. The JSON on its **Claude Code** page uses the `managed-settings.json` format and accepts `hooks` and `statusLine`, two settings that run commands on the developer's computer. Claude Code in the terminal applies them as managed settings and doesn't ask the developer first.

Priya has two conditions to check. The settings require Claude Code 2.1.336 or later. Earlier versions ignore them while still using the organization's connection, so an engineer on an old version keeps working without the check. The computer must also accept the organization's commands, or neither setting applies.